**Users finish signing in at our identity provider, but Claude Desktop on 3P refuses the callback over its referrer. How do I find out what to allow?**

Read the app log. When the app rejects an OAuth sign-in callback because of its referrer, the log names the host it rejected. Add that hostname to `oauth.additionalRedirectReferrerHosts` in the MCP server's `managedMcpServers` entry.

The host of the authorization URL is already accepted as a referrer, and this setting lists further hosts accepted besides it. Its type is a single string of hostnames separated by spaces, not a JSON array:

```json
"oauth": {
  "additionalRedirectReferrerHosts": "login.example.com sso.example.com"
}
```

That fragment goes beside your other `oauth` settings.